A developer building a podcast transcript editor proves his app's identity to `auth.claude.com` with a JWT from his identity provider. He reasons that the JWT already identifies the app, so he drops the app's ID from his token refresh calls.

Claude Platform OAuth (in beta) needs it anyway. When an app authenticates with a client assertion, which is that provider-issued JWT, each `POST` to the pushed authorization request (PAR), token and revocation endpoints carries three parameters in its body. A JSON body includes these alongside the request's other parameters:

```json
{
  "client_id": "YOUR_CLIENT_ID",
  "client_assertion_type": "urn:ietf:params:oauth:client-assertion-type:jwt-bearer",
  "client_assertion": "JWT_FROM_YOUR_IDENTITY_PROVIDER"
}
```

The `client_id` is the OAuth app's client ID and stays mandatory beside an assertion. The `client_assertion_type` is always that fixed URN, and `client_assertion` holds the JWT itself.